**Q: What is Claude supposed to check before it writes a custom parser with the instrument-data-to-allotrope skill?**

The skill, which is in the bio-research plugin of Anthropic's knowledge-work-plugins repository and converts instrument files to Allotrope Simple Model (ASM) format, has a pre-parsing checklist. It tells Claude to always do four things before writing a custom parser:

1. Check whether the allotropy library supports the instrument, and use the native parser if one is available.
2. Find a reference ASM file, either in `references/examples/` or by asking the user.
3. Review the instrument-specific guide in `references/instrument_guides/`.
4. Validate against the reference by running `validate_asm.py --reference <file>`.

A validation run against a known good file looks like this:

```bash
python scripts/validate_asm.py output.json --reference known_good.json
```